**Submitting, tracking and measuring a Claude plugin**

A developer who wants a plugin in the Claude directory has three jobs: hand the plugin in, follow its review, and learn how it is used after launch. On September 25, 2026, Anthropic announced a new developer portal that covers all three, with usage analytics appearing once the plugin is live. Its name is the directory submission portal.